**Looking for the model field in the wrong place**

If you search the configuration of a self-hosted environment for a model option, you will not find one, because Claude Managed Agents (beta) sets the model on the agent. That agent may use any model Managed Agents provides: `claude-haiku-4-5-20251001`, `claude-haiku-5-5`, `claude-sonnet-4-6`, `claude-sonnet-5`, `claude-sonnet-5-5`, `claude-sonnet-5-6`, `claude-opus-4-5-20251101`, `claude-opus-4-6`, `claude-opus-4-7`, `claude-opus-4-8`, `claude-opus-5`, `claude-opus-5-5`, `claude-opus-5-6`, `claude-mythos-preview`, `claude-mythos-5`, `claude-mythos-5-1`, `claude-mythos-5-2`, `claude-fable-5`, `claude-fable-5-1` and `claude-fable-5-2` are all supported. The full range applies to self-hosted sandboxes, which run tool calls on your infrastructure through a `self_hosted` environment.